A 404 response when listing members' "Instructions for Claude" and Cowork "Global instructions" text can come from the type of organization being queried. Organizations on the Team plan, Console organizations and every other non-Enterprise organization get that status code. Only an Enterprise organization's UUID works in the Claude Compliance API's beta endpoint `GET /v1/compliance/organizations/{org_uuid}/user_preferences`.